# Version checklist for querying Claude Code spans across a mixed fleet

An organization whose machines run different Claude Code releases will see different attributes in its beta OpenTelemetry traces. Check each query against these thresholds.

**v2.1.268 or later: `first_content_ms`.** On `claude_code.llm_request`, the span for a model request, this is the time from request start to the first content block of the successful attempt. Requests that fell back to the non-streaming path omit it. It differs from `ttft_ms`, which ends at the first event of the response stream, ahead of the first token, and from `duration_ms`, which is wall-clock time with retries.

**v2.1.300 or later: two GenAI semantic convention attributes.**
- `gen_ai.provider.name` tells platforms apart: `aws.bedrock` covers Amazon Bedrock and its Mantle endpoint, `gcp.vertex_ai` covers Google Cloud's Agent Platform, and everything else is `anthropic`. The request span's `gen_ai.system` cannot do this, since its value is always `anthropic`.
- `gen_ai.conversation.id` holds the session ID for the main session's spans and the `agent_id` for a subagent's spans. The `OTEL_METRICS_INCLUDE_SESSION_ID` setting has no effect on it. Most in-process teammate spans lack it, and some spans from a subagent or an in-process teammate include the session ID.

**v2.1.341 or later: `refusal_category`.** A refused request gets its category here when one is available. It complements `stop_reason`, the API's value such as `end_turn`, `tool_use`, `max_tokens`, `stop_sequence`, `pause_turn`, or `refusal`, which `gen_ai.response.finish_reasons` repeats as a string array.

**From v2.1.349: summed token counts.** When one request's attempts produce several `api_request` events, every token count on the `claude_code.llm_request` span is the total across those events.